The private equity plugin is an add-on in Anthropic's financial services plugins for Claude. It sources and screens deals, runs due diligence checklists, drafts IC (investment committee) memos, and monitors the KPIs (key performance indicators) of portfolio companies. It builds on the financial analysis core plugin, which holds the shared tools and data connectors and should be added before it.